A ticket saying that a Claude-based summarizer dropped the key point of a document is a good candidate for an eval case, since inputs that someone complained about are often the most valuable ones. The practical step is to locate the tracker or channel where these complaints accumulate. In the `/claude-api build-eval` workflow, this material is the source described as bug reports, support tickets or "this went wrong" examples, ranked directly after production logs.